# Notification hook input fields in Claude Code

A Notification hook runs when Claude Code sends a notification. On top of the input fields common to all hooks, it receives three of its own: `message` carries the notification text, `notification_type` names the type that fired, and `title` is optional. The example below has no `title`.

```json
{
  "session_id": "abc123",
  "transcript_path": "/Users/.../.claude/projects/.../00893aaf-19fa-41d2-8238-13269b9b3ca0.jsonl",
  "cwd": "/Users/...",
  "hook_event_name": "Notification",
  "message": "Claude needs your permission",
  "notification_type": "permission_prompt"
}
```